Web search is a conditional step in the Common Room plugin's compose-outreach skill. Claude is told to skip it when Common Room has returned strong signals, and to run it when signals are thin or the user asks for external hooks. The skill gives two queries:

```
"[company name]" funding OR acquisition OR launch OR announcement
"[contact full name]" "[company name]"
```

The first covers the last 30 days, and the second looks for recent articles, interviews, posts or talks. Preferred hooks are public, under two weeks old and signal change, such as growth, a new role, a new product or a new market.